**Q: Two Zoom Rooms paths keep tripping me up: `/metrics/zoomrooms/issues` and `/metrics/issues/zoomrooms`. What's the difference, and what else is there for rooms?**

They return different things. In the Dashboards tag of the Zoom Accounts API, as listed in the Accounts reference of the Zoom plugin for Claude, `GET /metrics/zoomrooms/issues` (`dashboardZoomRoomIssue`) returns the top 25 issues of Zoom Rooms. `GET /metrics/issues/zoomrooms` (`dashboardIssueZoomRoom`) returns the top 25 Zoom Rooms with issues. The final segment of each path names what you get back. Adding a room ID, `GET /metrics/issues/zoomrooms/{zoomroomId}` gets issues of Zoom Rooms by that ID. For the rooms themselves, `GET /metrics/zoomrooms` lists Zoom Rooms and `GET /metrics/zoomrooms/{zoomroomId}` gets Zoom Rooms details.